`MaxSessions 1` in `sshd_config`, combined with a login that asks for a one-time code, changes how people work in a Claude Desktop SSH remote session. Users get a prompt for the code at each sign-in for a connection or for a terminal tab. Commands that start with `!` fail on such a host, so users should run their commands in a terminal tab instead.